**Where the Message Batches API runs**

The Message Batches API accepts many Messages API requests in one submission and processes them asynchronously, handling each request independently. A developer polls for the batch's status and collects the results once processing has ended. Its availability depends on three things: the model, the platform, and the API surface that the requests belong to.

Model choice places no restriction on batching. Batch processing is available on every Claude model, so a workload written for Claude Opus 5.5 (`claude-opus-5-5`), Claude Sonnet 5.6 (`claude-sonnet-5-6`) or Claude Haiku 5.5 (`claude-haiku-5-5`) can be submitted as a batch. Individual batch features can be narrower than this. The extended output beta, for example, works only with models that have a batches output ceiling, while batching itself covers all models.

Three platforms offer batch processing of Messages requests, and the feature is stable on each:

- the Claude API
- Claude Platform on AWS
- Claude Models on Google Cloud (Anthropic managed)

The API surface is where a real exclusion appears. A batch is a collection of Messages API requests, and batch processing is not available for Managed Agents. A team that has built a workflow on Managed Agents cannot hand that workflow to the Message Batches API. Work meant for batching has to be expressed as Messages requests and sent to `/v1/messages/batches`.

As an illustration, a content moderation job over thousands of posts qualifies on any of the three platforms and with any Claude model, provided that each post is sent as its own Messages request inside the batch.